**Annotated environment template for a PHP app with beta Claude clients**

Two platform clients in the Anthropic PHP SDK accept a workspace ID from an environment variable in place of a constructor argument. Both are in beta. This template holds the two variables, with blanks to fill in per deployment:

```bash
# Claude Platform on AWS (beta)
ANTHROPIC_AWS_WORKSPACE_ID=

# Claude Models on Google Cloud, Anthropic managed (beta)
ANTHROPIC_GOOGLE_CLOUD_WORKSPACE_ID=
```

**First variable.** `ANTHROPIC_AWS_WORKSPACE_ID` belongs to `Anthropic\Aws\Client` and stands in for `new Anthropic\Aws\Client(workspaceId: ...)`. Setting it does not remove the client's soft dependency, a companion package the client requires: `aws/aws-sdk-php` is still needed. "AWS" in the name refers to Claude Platform on AWS, which is only one of three AWS routes in the SDK. The two Amazon Bedrock routes have their own classes, `Anthropic\Bedrock\MantleClient` for `bedrock-mantle` and `Anthropic\Bedrock\Client` for `bedrock-runtime`.

**Second variable.** `ANTHROPIC_GOOGLE_CLOUD_WORKSPACE_ID` belongs to `Anthropic\GoogleCloud\Client` and replaces passing the ID as in `new Anthropic\GoogleCloud\Client(workspaceId: ...)`. The soft dependency here is `google/auth`. This client serves the Anthropic managed offering of Claude Models on Google Cloud. A deployment on the Google managed offering uses another class altogether, `Anthropic\Vertex\Client`, which is obtained through `::fromEnvironment()`.

**Before filling in a blank**, confirm three things for that deployment:

1. The platform is Claude Platform on AWS or the Anthropic managed Google Cloud offering.
2. The code instantiates the matching class.
3. The matching package, `aws/aws-sdk-php` or `google/auth`, is part of the project.